Seeing the Claude Console does not settle which product a team has, because more than one product is managed there. The biller is a clearer sign. Claude Platform on AWS is billed through AWS Marketplace. When Anthropic bills for the first-party Claude API or for claude.ai plans, with management in the Claude Console and at claude.ai, the team holds a direct Anthropic account.